Public issues, discussions and pull requests are the wrong place for a vulnerability found in the Model Context Protocol (MCP) specification, an official SDK or another project repository: MCP policy says not to report security problems there. Identify the repository that is affected and file privately at `github.com/modelcontextprotocol/<repo>/security/advisories/new`, where `<repo>` stands for that repository. What this opens is a private advisory.